**Where refusals show up once calls run in the background**

Knowing that a turn was refused or failed takes more than one lookup when a Claude Managed Agents (beta) session has async tools on. Keep the existing check of `stop_reason`, named `stopReason` in Java and PHP and `StopReason` in C# and Go. Then inspect idle events for `stop_details`, named `stopDetails` in Java and PHP and `StopDetails` in C# and Go. Finally, read the `session.error` events.